**Security briefing: credentials in the claude-quickstarts Daytona demo**

*Scope.* This briefing covers the Daytona demo in anthropics/claude-quickstarts, where a host app, `daytona_webhook.py`, claims work items from a self-hosted environment's queue and starts a Daytona sandbox for each managed-agent session.

*Premise.* The agent runs arbitrary bash, so anything placed in the sandbox is readable by the agent. For that reason the environment key never leaves the host by default. The sandbox receives the work item's per-session `secret` and nothing else. The sessions token inside that secret covers a single session, so if one leaks it cannot be used to claim another session's work.

*Entry point.* The host exposes one route, `POST /`. Requests face a 1 MiB body cap and a signature check before the SDK poller drains the queue. Work items with the wrong environment or a wrong ID shape are skipped, and a started sandbox labelled with the session ID is reused.

*Cost of the default.* Skills are not downloaded, because the skills API accepts only the environment key. The runner in the sandbox logs `failed to download skill` and continues.

*Items without a secret.* Some environments do not issue per-session secrets. When a work item has none, the webhook force-stops it and logs `REFUSED`.

*Override.* Setting this variable on the host runs such items with the environment key inside the sandbox and also restores skill downloads:

```sh
export ALLOW_ENVIRONMENT_KEY_IN_SANDBOX=true
```

The README says to use it only when every session in the environment trusts every other.